The `download` method on `client.files()` takes a file ID and retrieves a Managed Agents session file in the Anthropic Java SDK. It is opened in a try-with-resources block, and its `body()` goes to `Files.copy`. In the code below, `entry` comes from the session's beta file list and `outDir` is a local folder. The copy is named by file ID and replaces any file already at that path.

```java
try (var download = client.files().download(entry.id())) {
    Files.copy(download.body(), outDir.resolve(entry.id()), StandardCopyOption.REPLACE_EXISTING);
}
```